**Decision guide: can you expect a cloud run in the remote session list?**

Claude Enterprise organizations use the Compliance API's remote session endpoints to list cloud sessions and read their transcripts (coverage of some products is in beta). Whether a scheduled task's cloud run shows up depends on the kind of task and, for one kind, on whether the run belongs to a project. Work through these checks in order.

**1. Identify the kind of task.** Look at what the user put into the scheduled task form. Adding a repository, a GitHub event trigger, or an API trigger creates a Claude Code cloud scheduled task. Those three are examples of how such a task gets made, not a complete list.

**2. For a Cowork scheduled task, expect the run.** The remote session list returns cloud runs of these tasks. A task created in the unified Claude experience is covered in the same way.

**3. For a Claude Code cloud scheduled task, check for a project.** Most runs of this kind never appear in the list. The exception is a run that belongs to a project in the new projects experience, which the list can return.

| Task | Run belongs to a project in the new projects experience? | Remote session list |
| --- | --- | --- |
| Cowork scheduled task, run in the cloud | Not a deciding factor | Returns the run |
| Claude Code cloud scheduled task | Yes | Can return the run |
| Claude Code cloud scheduled task | No | Do not expect the run |

The middle row says "can return," so treat a project run as possible rather than guaranteed when you count on coverage. A missing Claude Code run is also no evidence that the task never ran, because the list omits most of them.